**`attribution.pr` (Claude Code setting)**

`attribution.pr` is a string that sets the attribution text Claude Code adds to pull request descriptions, and any settings file can hold it. While it is unset, the added text is `🤖 Generated with [Claude Code](https://claude.com/claude-code)`. An empty string hides that text:

```json
{
  "attribution": {
    "pr": ""
  }
}
```

Setting `attribution.pr` also makes Claude Code ignore the deprecated `includeCoAuthoredBy` key, and commits use the default attribution if `attribution.commit` was left unset.